The `web-fetch` subagent can take a shorter path through Claude Code's auto mode. When your `WebFetch(domain:...)` allow rules or the preapproved domains cover every URL in its task, Claude Code can skip two classifier checks: the review of the task description at spawn time and the review of each action. The subagent then starts in `dontAsk` mode, so any other fetch that needs approval is denied. The third check, the review of its work and final report, still runs.